**`[1m]` for Opus 4.6 and Sonnet 4.6 on Microsoft Foundry**

`[1m]` is the suffix that gives Opus 4.6 and Sonnet 4.6 the 1M token context window in Claude Code on Microsoft Foundry. Append it to the deployment name in `ANTHROPIC_DEFAULT_OPUS_MODEL` for Opus 4.6, or in `ANTHROPIC_DEFAULT_SONNET_MODEL` for Sonnet 4.6. In this Bash or Zsh example, `{deployment}` stands for the name of an Opus 4.6 deployment:

```bash
export ANTHROPIC_DEFAULT_OPUS_MODEL='{deployment}[1m]'
```